A user who needs only one part of a scraping workflow in Claude Code can run a single stage by itself. Building a schema is the job of `/scrape-define`. For exploring and validating a site there is `/scrape-spec`, and extraction code is generated with `/scrape-codegen`. All three are standalone skills of the Zyte Web Data plugin, whose marketplace listing describes them as individual stages of its workflow.